**Cease-and-desist responses that are escalated to outside counsel**

Going on offense against a weak claim makes sense when business uncertainty is real and choosing the forum helps, but a declaratory judgment action or cancellation means a lawsuit plus budget and leadership sign-off; Claude is instructed to escalate it without drafting. Attacking vulnerable rights directly, through a TTAB filing to cancel the mark or a move to invalidate the copyright registration, is also escalated. That route stands apart from the dispute and is slow, costly and public. The ip-legal cease-desist skill in Anthropic's claude-for-legal repository labels these options E and F.